Anthropic's Small Business plugin is vendor-neutral, according to the gotchas file of its smb-onboard skill, and the rule is kept in `shared/connector-neutrality.md`. The gotchas file describes two errors. An owner on Xero who is told to "connect QuickBooks first" hears that their tool is second-class. An owner with no bookkeeping tool who is told to get a specific one hears an ad. The file calls both wrong.